Code Review admin settings gained optional monthly spend limits per repository in Claude Code 2.1.354. An admin can set a default limit that applies to each repository, or set a limit for just one repository. The purpose is to keep a busy repository from using up the budget.